**Choices before a command runs in Claude Code**

Before `npm test` runs in a Manual mode session, Claude Code displays the Bash command and lets you accept it once with Yes, refuse with No, pick "Yes, and don't ask again for: npm test *", or pick "Yes, and switch to auto mode". This display is a permission prompt. Not every prompt has the same choices: the auto mode option doesn't always appear, and some commands, `find -delete` and `watch` among them, get a prompt whose only approval is for a single run.